**Q: My RAG system tends to give longer answers than my reference answers, often in bullet points. I figured the Claude Cookbook's evaluation wants a close text match. Would it fail those?**

A close text match is not what it checks. In the end-to-end evaluation of the Claude Cookbook's retrieval augmented generation (RAG) guide, published July 2, 2024, the judge model was Claude 3.5 Sonnet, and it graded on substance. It marked answers correct when the wording differed, when the format differed, and when extra detail was added. One answer that restated the reference as structured bullet points passed, for example.

Two conditions applied. The answer had to keep the critical information from the reference, called the Correct Answer, and it could not contradict that reference.